Routing a Claude API tool call to the right desktop handler takes two pieces of information: which action is wanted, and which toolset it belongs to. Consider the block `{"type": "tool_use", "id": "toolu_...", "name": "left_click", "toolset_name": "computer", "input": {"coordinate": [512, 742]}}`. The action is a left click at `[512, 742]`, and it comes from the computer use toolset, `computer_toolset_20260801`. The dispatcher finds the action in `name` and the toolset in `toolset_name`, and should use the pair.